**How can my Claude Code mod show a line right above where I type?**

And what happens if another installed mod wants that spot too?

**Answer:** That strip directly above the prompt input is called the band. Filter a `ui.render` hook on `{ component: 'AbovePrompt' }` and return a tree of elements to draw your row, or return `next(e)` to draw nothing:

```javascript
let message = ''

on('ui.render', { component: 'AbovePrompt' }, async ($, e, next) => {
  if (message === '') return next(e)
  const { Text } = $.ui.resolve(e)
  return Text({ children: [message] })
})
```

On Claude Code v2.1.323 or later, each mod that draws in the band gets its own row, and the rows stack from the top in the order mods run. Earlier releases shared one drawing among all mods.